**`session.files_synced`**

`session.files_synced` is an event that a self-hosted Claude Managed Agents server sends when it finishes copying a turn's outputs, the files that an agent writes under `/mnt/session/outputs` in its sandbox. It's one of the file events, which are in preview and subject to change. File events require the `self-hosted-files-2026-12-09` beta in the `anthropic-beta` header:

```text
anthropic-beta: self-hosted-files-2026-12-09
```